The Krisp plugin for Claude, which adds meeting context via transcripts and notes, provides seven tools. Its Claude Marketplace listing names them as follows:

- `date_time`
- `get_multiple_documents`
- `get_user_preferences`
- `list_action_items`
- `list_activities`
- `list_upcoming_meetings`
- `search_meetings`

Three of the names begin with `list_`, two begin with `get_`, and the remaining two are `date_time` and `search_meetings`.